Dmitri maintains a Windows support tool with built-in video calls, and a colleague's bug report says only that a call returned 7. Another report mentions 2. He wants the usual cause of each before he opens the debugger.

The partner-built Zoom plugin in anthropics/knowledge-work-plugins includes a quick reference of error codes for the Zoom Video SDK for Windows, each paired with a common cause:

| Code | Name | Common cause |
|---|---|---|
| 0 | Success | none |
| 1 | Wrong_Usage | Calling a method in the wrong state |
| 2 | Internal_Error | Video not ready, subscribing too early |
| 7 | Invalid_Parameter | NULL pointer, bad HWND |
| 8 | Call_Too_Frequently | A `Sleep()` is needed between calls |

For the 7, Dmitri should look for a NULL pointer or a bad window handle (HWND). For the 2, he should check whether the app subscribed before the video was ready, for example in `onUserJoin` instead of `onUserVideoStatusChanged`.